**Q: Batch has ended. How do I read the output in Python and tell which response belongs to which prompt?**

With the Anthropic Python SDK, iterate over `client.messages.batches.results(...)`, passing the ID of the batch you created through the Message Batches API:

```python
for result in client.messages.batches.results(message_batch.id):
    print(result.custom_id, result.result.type)
```

Every result carries the `custom_id` you gave the request at submission, which links it to its prompt. The outcome sits at `result.result.type` and is one of four values: `"succeeded"`, `"errored"`, `"canceled"` or `"expired"`. An ended batch doesn't mean every request worked, so branch on that type before using a result. A succeeded result holds a message, an errored one holds an error, and an expired request should be resubmitted.